`multiagent` is the block in a Claude Managed Agents (beta) agent definition that holds the orchestration settings, and it carries a `type`. Setting that type to `multiagent_20261001` lets one agent use three things together: subagents it delegates to, dynamic workflows (programs that run many agents in the background) and an advisor model it consults. Each of the three can be switched on or off.

```json
{
  "multiagent": { "type": "multiagent_20261001" }
}
```

Amazon Bedrock accepts only the `coordinator` type in this block.